**Q: I like to keep things DRY, so I define one `shadow` object at the top of my `pptxgenjs` script and pass it to every shape. Any problem with that?**

Yes. According to Anthropic's `pptx` skill in anthropics/skills, `pptxgenjs` mutates option objects in place, converting their values to EMU units on first use. A `shadow` or options object must therefore never be shared across two `add*` calls; build a fresh object each time. A similar rule holds for the presentation itself: create one `new pptxgen()` per output file and never reuse an instance.

While you are working on shadows, keep `offset` at 0 or above, because a negative offset corrupts the file. To cast a shadow upward, use `angle: 270` with a positive offset.